**Q: I set `costPriority` to 0.9 in an MCP sampling request because I'm happy to pay for the best model. Did I get that right?**

You have it backwards. In Model Context Protocol (MCP) Sampling, `costPriority` expresses how much minimizing cost matters, so 0.9 asks the client to favor cheaper models. A server describes its needs with three normalized values from 0 to 1:

- `costPriority`: higher values prefer cheaper models.
- `speedPriority`: higher values prefer faster, lower-latency models.
- `intelligencePriority`: higher values prefer more capable models.

To signal that capability matters more than price, lower `costPriority` and raise `intelligencePriority`. The client still makes the selection from the models it has. Sampling is deprecated as of protocol version `2026-07-28`, so existing implementations SHOULD migrate to direct LLM provider API integration.